# Unlisted hosts and `WebFetch` in the Claude Desktop Code tab

`WebFetch` in a Claude Desktop Code tab session is not stopped from reaching a host merely because that host is missing from the administrator's list; being listed only allows the host. Shell commands, in contrast, are restricted by the list where the sandbox runs. This is how the Claude apps gateway's egress allowlist behaves for a Code tab session under a `cli` policy with `parentSettingsBehavior: "merge"` in place.